A consultant looks after Claude for three clients and has written one script that stops staff from asking for particular integrations. Client A is a Claude Enterprise organization. Client B builds on Claude Platform through the Claude Console. Client C is on Claude Enterprise with HIPAA readiness enabled. He wants to know where the script can run.

His script calls the Set Connector Request Block endpoint, which blocks one directory connector for an organization and belongs to the Connectors API. That API is in beta and is available to Claude Enterprise organizations only. It is not available to Claude Platform (Claude Console) organizations, or to organizations with HIPAA readiness enabled.

Only Client A qualifies. There, the script needs an Admin API key with the `write:connector_requests` scope and the header `anthropic-beta: ce-connectors-2026-09-16` on every request.